**Where fast mode is off by default and where it is unavailable**

On `vertex`, self-hosted Claude Managed Agents cannot use fast mode. The picture differs for `bedrock` and for a model gateway whose format is something other than `anthropic-messages`: fast mode starts out disabled there but can be enabled per model. Confirm that your provider serves the model in fast mode, then open that model's entry and set `fast_supported` to `true`.